With the Clinical Trial Protocol skill, the recommended prompt to Claude puts an endpoint check ahead of the drafting:

```
Our planned primary endpoint is [endpoint]. Before you draft, check it against similar trials and FDA guidance. List any risks and alternatives, and cite your sources. Then wait for me to confirm the endpoint and sample size assumptions.
```

Claude can run that comparison and list risks and alternatives. Once the user confirms the endpoint and sample size assumptions, Claude can draft the protocol using the company's template.